Inside `com.anthropic.models.beta.messages.batches`, the Claude Java SDK keeps the params classes that pair with `client.beta().messages().batches()`, the client path for Message Batches (asynchronous Messages API requests) that need a beta feature. The two classes are `BatchCreateParams` and `BatchResultsParams`. Neither one has a `Beta` prefix: they are spelled exactly like their non-beta counterparts, and the `beta` segment in the package name is what sets them apart.

```java
import com.anthropic.models.beta.messages.batches.BatchCreateParams;
import com.anthropic.models.beta.messages.batches.BatchResultsParams;
```